`AUTHRET_KEYORSECRETEMPTY`, `AUTHRET_JWTTOKENWRONG` and `AUTHRET_OVERTIME` are the Zoom Meeting SDK `AuthResult` failure codes named in `onAuthenticationReturn` of the `AuthServiceEventListener` template, found in the partner-built Zoom plugin's Windows reference in Anthropic's knowledge-work-plugins repository. They mean, in order, that the SDK Key or Secret is empty, that the JWT token is invalid, and that authentication timed out. Other than `AUTHRET_SUCCESS`, any remaining code reaches the default branch.

```cpp
    case AUTHRET_KEYORSECRETEMPTY:
        std::cerr << "SDK Key or Secret is empty" << std::endl;
        break;
    case AUTHRET_JWTTOKENWRONG:
        std::cerr << "JWT token is invalid" << std::endl;
        break;
    case AUTHRET_OVERTIME:
        std::cerr << "Authentication timeout" << std::endl;
        break;
    default:
        std::cerr << "Authentication failed: " << ret << std::endl;
```